A developer who plans to set an extended thinking budget, or who expects thinking output in something other than a summary, has to plan differently for two models: Claude Fable 5 and Claude Mythos 5. Neither accepts extended thinking budgets, and both give back their thinking solely as summaries. Adaptive thinking is the only thinking type available on Claude Fable 5 and on Claude Mythos 5.